Mei has two machines executing Claude Code cloud sessions for her research lab, one left at its defaults and one started with a higher `--capacity`. She wants to know whether a session's own numbers are found in the same place on both.

They are not. Both machines are runners in a Claude Code self-hosted environment, which is in public beta on Team and Enterprise plans. A runner executes each session in its own child process, and every child has its own OpenTelemetry metrics. How those are exposed depends on the runner's `--capacity` flag.

At the default `--capacity 1`, the runner does no rewriting, and the session's child binds its own Prometheus endpoint on port 9464 as usual. With `--capacity` above one, the runner rewrites how child metrics are exposed, and they can be passed through to the runner's own `/metrics` endpoint.